**SaaS competitors, 2x2 grid. Which axes does Anthropic's Market Researcher plugin list?**

Two pairs appear under Technology/SaaS. The first is product breadth × customer segment, and the second is integration depth × geographic reach. In a 2x2 matrix, each pair supplies the two dimensions that are crossed to make four quadrants, so one grid sets product breadth against customer segment, while the other sets integration depth against geographic reach. Both come from the "Frameworks Reference" file (`references/frameworks.md`) of the competitive-analysis skill in the Market Researcher agent plugin, part of Anthropic's GitHub repository anthropics/financial-services, which presents them as common axis pairs for that industry.